A hobbyist programmer has cloned Anthropic's claude-agent-sdk-demos repository from GitHub and wants to find where the shortcut for starting a research session lives, so she can read how it is labeled. She finds it in the research-agent demo, a multi-agent system that researches a topic and produces PDF reports. The `/research <topic>` slash command is defined in `research-agent/.claude/commands/research.md`.

The file opens with YAML frontmatter, a small block of settings between two lines of dashes:

```yaml
---
description: Start a focused research session on any topic
argument-hint: "<topic>"
---
```

The `description` field states what the command does, and `argument-hint` is set to `"<topic>"`, the thing a user supplies after typing `/research`. Below the frontmatter comes the prompt itself.